Analysts at a car-sharing service want a filter for "events that came from Anthropic", yet the converted records carry no vendor label. The developer had mapped only fields that exist in the incoming activity.

Some attributes have no incoming field; the pipeline supplies them. When Compliance API Security posture activities are mapped to the Open Cybersecurity Schema Framework (OCSF, an open schema for security events), every event gets three constants and one computed value:

```python
event["metadata"]["version"] = "1.6.0"
event["metadata"]["product"] = {
    "vendor_name": "Anthropic",
    "name": "Compliance API",
}
event["type_uid"] = event["class_uid"] * 100 + event["activity_id"]
```

This Python runs once `class_uid` and `activity_id` are set. An Entity Management event (class `3004`) with `activity_id` `4` (Delete) gets `type_uid` `300404`. The version constant is `1.6.0` because the mapping targets that OCSF release. Analysts can now filter on `metadata.product.vendor_name`.